An operations lead at a furniture importer wants Claude to do two jobs the company's way: routine sales prep, and an unusual quarterly freight review. He isn't sure whether to start from something ready-made.

The two jobs point in different directions. Anthropic publishes pre-built Claude plugins (groups of files that teach Claude a specific job) for common roles such as Sales, Finance and Legal, and they can be customized with company context. That is the place to start for sales prep.

The freight review calls for building a plugin from scratch. That route fits when an existing plugin doesn't cover the workflow and customizing one doesn't close the gap, when a team wants its standards, judgment calls and process docs packaged so everyone works from the same playbook, or when Claude must coordinate a particular combination of data sources, criteria and deliverable. Plugins come with all paid plans.